# Decision guide: marking contact confidence in a lead-finder prospect list

In Anthropic's Small Business plugin, the lead-finder skill produces a list of prospective customer companies, and its output template treats contact confidence as mandatory. Each contact row carries one of three levels, chosen by how the contact detail was obtained.

| How the detail was obtained | Level |
|---|---|
| The address or number came from a source that confirms it | verified |
| It was constructed from a pattern, such as a standard email format | inferred |
| No route was found | unknown |

**If an email address was built from a pattern, mark it inferred.** The template warns that sending to inferred addresses at volume is how a domain gets flagged as spam. It says the damage lasts months and reaches the owner's real customer email too. The label exists so that the outreach step can handle those contacts differently.

**If no person was identified, say so in the spreadsheet.** The XLSX file's "Contact" column holds a name and title, or "unknown". The row has other columns that describe the company itself: "Size" as employees, locations or revenue band, and "Location" as the city and its distance from the owner.

**Should a prospect with an unknown contact be dropped?** The template's worked example, which uses made-up companies, keeps one. Its third prospect, Fairmount Commercial, appears with the line "Contact unknown — general office line only". The template comments that the row was "kept anyway, marked honestly", on the grounds that the business owner may already know them.